**Q: I sized my output limit by estimating how long the final answer would be, like I always have. A colleague says that's wrong for Claude Sonnet 5.5. Who's right?**

Your colleague. On Claude Sonnet 5.5, `max_tokens` has to cover the model's thinking as well as the reply. Thinking tokens count toward the limit even when the thinking content isn't returned to you, so a number sized for a request without thinking can cut the answer off. Leave room for both parts.

Agentic coding has a specific recommendation: set `max_tokens` to 128,000, the maximum for Claude Sonnet 5.5, and stream the response.